**Q: Funny one: my Claude Sonnet 5.5 computer-use code runs on Amazon Bedrock, but the identical tool definition fails on Google Cloud. Why?**

The platforms differ on the older tool type. Amazon Bedrock still accepts `computer_20251124` for Claude Sonnet 5.5. The Claude API and Google Cloud don't, and both return a 400:

```
'claude-sonnet-5-5' does not support tool types: computer_20251124.
```

On those two platforms, declare the computer toolset in your `tools` array:

```json
"tools": [{"type": "computer_toolset_20260801"}]
```

Don't carry the Bedrock allowance forward to the next model version. Claude Sonnet 5.6 rejects `computer_20251124` on Amazon Bedrock too.